A `source` that begins with `./` and spells out the whole path from the marketplace's root became a loading requirement for certain plugins in Claude Desktop v19.9903.0, released 2026-12-10. Administrators of third-party (3P) deployments were to fix nonconforming entries ahead of the update. The rule concerns marketplaces that set `metadata.pluginRoot`, and the plugins stored there.